**Incident review: two customers, one error code, two different fixes**

*Setting.* A company runs two OAuth apps, Drafts and Reports, and bills Claude API usage to its customers' Claude organizations through linked billing (Claude Platform OAuth, beta). Each app has its own operator service account.

*Symptom.* After a deployment of Drafts, requests for customers A and B both returned 403 `user_profile_billing_not_authorized`. That code means that no connection (the record tying a customer's organization to one of the company's user profiles) allowed the request to bill the profile it named. The response doesn't say why.

*Method.* The team took the four causes in their set order: the request, a customer who never linked through this app, an ended connection, and a refusal despite a `connected` status. Checking the link through the expected app separates the last three.

*Customer A.* The job for A named the right profile but authenticated as the Reports service account, and A had linked only through Drafts. A request has to authenticate as the operator service account of the app that the customer linked through, or with that connection's access token. Restoring the Drafts credential fixed it. Asking A to link again would not have helped.

*Customer B.* This request was correct, but B's connection status for Drafts read `not_connected`. B had linked through Reports only, and a link through another app doesn't carry over; the same holds for a separate test app. Until B linked through Drafts, Drafts requests could bill only the company, with `bill_to: "self"`.

*Follow-up.* Logging for refused requests now records the whole `error.message` and the request ID, which `/v1/messages` returns in the `request-id` header.